The Intermediate level of the Bedrock Edition of Anthropic's Prompt Engineering Interactive Tutorial runs from Chapter 4 through Chapter 7. Chapter 4 is titled Separating Data from Instructions, and Chapter 5 is Formatting Output & Speaking for Claude. Chapter 6 is Precognition (Thinking Step by Step), and the level ends with Chapter 7, Using Examples. The course teaches prompt engineering for Claude using Amazon Bedrock.